**Two startup scripts, and one wipes out the other's settings**

At a small agency, Ingrid's startup script and a colleague's script both set variables for Claude Code sessions. After she added hers, which writes with `>`, his variables went missing.

Both scripts are SessionStart hooks, run when a session starts or resumes, and both write to `CLAUDE_ENV_FILE`. That environment variable gives the path of a file where hooks persist variables for shell commands Claude runs later in the session. To set individual variables, a hook writes `export` statements there, using append (`>>`) to preserve what other hooks have set:

```bash
#!/bin/bash

if [ -n "$CLAUDE_ENV_FILE" ]; then
  echo 'export NODE_ENV=production' >> "$CLAUDE_ENV_FILE"
fi

exit 0
```

The `if` test writes only when the variable is set. It is available to SessionStart, Setup, CwdChanged, and FileChanged hooks, and not to a hook that runs in PowerShell. Ingrid changes `>` to `>>`.